**I'm on an older Claude Code build using Google Cloud's Agent Platform. It says "Please run /login," I do, and nothing improves. Why?**

Before Claude Code v2.1.273, a 401 from Agent Platform showed the generic `Please run /login` or `Failed to authenticate` message, and that advice can't refresh Google Cloud credentials. From v2.1.273, the same 401 reads `Google Cloud credentials expired or invalid`.

A 401 is how Agent Platform reports credential expiry, so refresh the Google credential itself. With application default credentials, run the command below, complete the sign-in, and retry:

```bash
gcloud auth application-default login
```

With a service account key file, confirm that `GOOGLE_APPLICATION_CREDENTIALS` points at a valid key.